A sales operations specialist has an agent that drafts outreach emails, and some go to malformed addresses. He wants feedback the agent can act on, not just a note that something went wrong. Anthropic's article on the Claude Agent SDK says the best form of feedback is providing clearly defined rules for an output and then explaining which rules failed and why. Its example is an email agent with two checks. One tests whether the email address is valid and throws an error if it is not. A separate check looks at whether the user has sent an email to that address before, and its outcome is a warning rather than an error. Applied to the outreach agent, a malformed address would come back as a named rule failure with its reason, which tells the agent what to fix.